Routing by task means that a production app built on Claude sends different kinds of work to different models inside the same endpoint, instead of using one model for everything. Consider an operations dashboard with a document processing route:

- Claude Haiku 4.5 classifies every incoming file.
- Claude Sonnet 5 drafts client updates.
- Claude Opus 5 handles only RFP (request for proposal) responses.

One queue is served by three models, with the model picked per task.